Choosing between Amazon's and Google's clouds for a Claude workload that needs a task budget or faster responses points to Google Cloud Vertex AI. Vertex AI runs task budgets as a beta and offers fast mode on a few models (Claude Fable 5.2 and Claude Mythos 5.2, and Claude Opus 5.6 only if the Fast Mode page names it for Vertex), while Amazon Bedrock has neither feature. If the workload instead needs server-side `fallbacks` or cache diagnostics, neither cloud helps, because both Bedrock and Vertex AI lack them.